Terms come first, the bucket second, and the workspaces for customer traffic last. That sequence matters because some of the settings involved are permanent once made. A company goes through it only once, and its purpose is to prepare an organization on Claude Platform to offer Enterprise Frontier Safeguards (EFS) to the company's customers. A company working on Amazon Bedrock uses the Bedrock procedure for offering EFS in place of this one.